**What does `createStreaming` expect as its argument in the Anthropic Java SDK? I was going to look for some special streaming request class.**

It takes a `MessageCreateParams`, which you assemble with its builder. A minimal request to Claude names the model, sets the token limit and adds a user message:

```java
MessageCreateParams params = MessageCreateParams.builder()
    .model("claude-opus-5-6")
    .maxTokens(64000L)
    .addUserMessage("Write a haiku")
    .build();

try (StreamResponse<RawMessageStreamEvent> streamResponse = client.messages().createStreaming(params)) {
    // read streamResponse.stream() here
}
```

In this example the model is given as the string `"claude-opus-5-6"`, and the token limit is written as a `long` literal, `64000L`. The chain starts at `MessageCreateParams.builder()` and finishes with `.build()`. The resulting object goes straight into `client.messages().createStreaming(params)`, which returns a `StreamResponse<RawMessageStreamEvent>`.